The `agent_toolset_20260401` toolset comes back in a Create Agent response (`POST /v1/agents`, Claude API Managed Agents beta) with two fields beside its `type`. The `configs` array holds per-tool configurations, and `default_config` is the resolved default configuration for agent tools. In the sample response, `configs` is empty, and the default is enabled with an `always_ask` permission policy.

```json
"tools": [
  {
    "configs": [],
    "default_config": {
      "enabled": true,
      "permission_policy": {
        "type": "always_ask"
      }
    },
    "type": "agent_toolset_20260401"
  }
]
```